To fill its weekend calendar, a local concert listing site has Claude Opus 5.6 look up shows online and return venue, date and headliner as JSON. The calls go through without errors, yet the editor, who expected references to the pages that Claude found, sees none in the result.

The request pairs web search, a server tool on the Claude API, with JSON outputs, where `output_config.format` sets the schema of the response. That pairing is accepted and succeeds, but the JSON carries no citations. Enabling the citations feature together with `output_config.format` is a different case and returns a 400 error. The site shouldn't build its display around citations from this request.

With server tools, the JSON to read is in the last `text` block. The Python and TypeScript parse helpers read the first `text` block, so these requests should call `client.messages.create()`.